A hotel group runs a parent organization on Claude Enterprise with a linked organization for each region. Priya, on the central platform team, has been keeping a separate key per region just to fetch plugin files, and rotating them is tedious.

One key can cover this through Anthropic's Plugins API. A `read:org_audit` or `read:compliance_org_data` key created for all of the parent's linked organizations can download plugin archives, including those in members' personal marketplaces, from any child organization that has access to the Plugins API. Priya names the region with the `organization_id` query parameter, using its UUID or `org_`-prefixed ID:

```bash
curl "https://api.anthropic.com/v1/organizations/plugins/$PLUGIN_ID/versions/$VERSION/content?organization_id=$ORG_ID" \
    -H 'anthropic-version: 2026-10-21' \
    -H "Authorization: Bearer $ANTHROPIC_API_KEY"
```

The `read:compliance_org_data` scope is accepted only while the Compliance API is enabled, and personal-marketplace downloads can be recorded on its activity feed.